The sales-enablement team at an elevator manufacturer maintains a Claude plugin for preparing quotes. Their build system tests each change, but someone still releases the update by hand, and a spreadsheet records which departments are meant to have it.

The company is a Claude Enterprise organization, so the Plugins API fits. It served three needs for such organizations: publishing new plugin versions from their own pipelines, controlling who can use each plugin, and taking inventory of their plugins. Here the build can publish the version as its last step, access can be set through the API, and a generated inventory can show which plugins exist.

The API came out of beta on December 14, 2026, and no longer required the `ce-plugins-2026-09-01` beta header. A request that omits it must include a valid `anthropic-version` header.